**Q: We distribute Claude Code ourselves and want versions pinned. I figured `DISABLE_AUTOUPDATER` in the Claude apps gateway policy locks everything down. Correct?**

You want the other variable. `DISABLE_AUTOUPDATER` stops background updates, while `DISABLE_UPDATES` blocks both background and manual updates, which is what fits pinning versions through your own distribution.

Set it in the `env` block of the Claude apps gateway policy, which merges environment variables into the Claude Code CLI process:

```yaml
managed:
  policies:
    - match: {}
      cli:
        env:
          DISABLE_UPDATES: "1"
```

The same block serves telemetry settings and model-name overrides. The CLI enforces `env`, and some variables, such as proxy and base-URL values, bring up a security approval dialog for the developer before they apply.